Rafael teaches high school science and writes Python on weekends. He wants an AI model to pull readings from the school's weather station service, and he learns best from full examples that he can run and adapt.

What he is building is an MCP (Model Context Protocol) server, which lets LLMs interact with external services through tools. The mcp-builder skill in Anthropic's anthropics/skills GitHub repository includes a Python Implementation Guide, described as a complete Python/FastMCP guide and meant to be loaded during Phase 2, Implementation. It covers:

- server initialization patterns
- Pydantic model examples
- tool registration with `@mcp.tool`
- complete working examples
- a quality checklist

The Pydantic examples matter because the skill says Python tools should define their input schemas with Pydantic. Rafael would register each weather lookup with `@mcp.tool` and finish by working through the checklist.